**Picking a model, or looking at Claude for financial services**

A knowledge worker deciding which Claude model to use can spend 7 minutes on a Claude Academy tutorial about that choice, called "Choosing a Claude model for knowledge workers." Someone who instead wants an overview of Claude for financial services needs 4 minutes, the length of the tutorial named "Claude for financial services overview."